Two people in the same genomics lab have opposite complaints. Tobias, a first-year student, wants to know how an analysis will be approached before any code runs, so he has been writing outlines by hand. Priya, a staff scientist, repeats familiar analyses and has no wish to read a proposal first.

Claude Science, which adds science plugins and interactive viewers to Claude, serves both. Left to itself, Claude may show a plan before long work or when a choice is the user's to make, but the user can steer this in either direction. Tobias can write, "Show me a plan before you start." Priya can write, "Skip the plan and run the analysis." Once Tobias has his plan, approving it lets Claude begin.